**My PDF is bigger than 30MB, so I assume Claude simply can't work with it. Right?**

Not quite. The maximum file size for code execution and file creation is 30MB per file for uploads and downloads, but Claude can process PDFs larger than 30MB through its computing environment, the sandbox where it writes and runs code. In that case Claude works on the PDF without loading it into the context window. This depends on code execution and file creation, so check that it's enabled. On Free, Pro, Max and Ultra plans the toggle is in Settings > Capabilities, while Team and Enterprise owners control it in Organization settings > Capabilities.